**Q: My understanding is that in claude-for-legal's reg-gap-analysis skill, a gap involving something the law outright bans goes to the top even when enforcement is a long way off. Have I got that right?**

Yes. Under Step 4 of this AI Governance plugin skill, a gap that is a prohibition rather than a process requirement is the first priority regardless of enforcement date. Prohibited practice is one of four sorting criteria. The others are a "hard deadline with teeth," meaning an effective date plus active enforcement plus real penalties; the effort-to-impact ratio, where updating policy language is cheap and adding human oversight to a deployed system is not; and use case overlap, where a gap affecting several use cases in the company's use case registry ranks above a gap affecting only one.